There are two ways to begin a bill lookup in a Claude chat: type a bill type or company name (Electricity, Water, Gas and Airtel Postpaid are examples), or attach the bill itself as a photo or a PDF. A numbered list follows, from which the user chooses the right company before sending the number found on the bill. This is how checking a bill works in MyBills AI, a Claude marketplace plugin for household bills in India.